The verification script for a Claude Enterprise MCP tunnel release loops over the chart and both images in `us-docker.pkg.dev/anthropic-public-registry`. It needs cosign 3 or later, with digests from the MCP tunnel releases page in place of the placeholders.

```bash
(
  set -- \
    --certificate-identity-regexp '^https://github\.com/anthropics/(mcp-gateway|tunnel)/\.github/workflows/publish\.yml@refs/heads/main$' \
    --certificate-oidc-issuer https://token.actions.githubusercontent.com
  for REF in \
    us-docker.pkg.dev/anthropic-public-registry/charts/tunnel@<chart-digest> \
    us-docker.pkg.dev/anthropic-public-registry/images/tunnel-gateway@<gateway-digest> \
    us-docker.pkg.dev/anthropic-public-registry/images/tunnel-client@<client-digest>
  do
    cosign verify "$@" "$REF" > /dev/null &&
      cosign verify-attestation --type slsaprovenance1 "$@" "$REF" > /dev/null &&
      echo "Verified $REF" || exit 1
  done
)
```

Each artifact gets a signature check and then a provenance check. `Verified $REF` prints only after both succeed, and `|| exit 1` ends the run at the first failure. With fewer than three `Verified` lines, don't deploy the release.